A tool that still runs after the HIPAA configuration is applied to a Claude Enterprise organization isn't necessarily covered by the Business Associate Agreement (BAA) with Anthropic. To see every Eligible Service, consult the Implementation Guide for Anthropic's HIPAA-ready offering. Two tools continue to function under the configuration without BAA coverage, and they sit outside the local sessions called "(local mode)": the Claude Code extension for JetBrains and the Claude Code extension for VS Code.